The prototype container for a 3D-printing slicer agent runs as root with a writable disk, because that made installing packages easy. Its developer expects some platform check to flag the setup if it is unsafe.

No such check exists for self-hosted sandboxes on Claude Managed Agents (beta). Anthropic does not inspect or verify the sandbox image. Meanwhile the agent's tools execute inside the sandbox with whatever permissions the developer's process holds, which in this prototype means root's permissions.

Hardening the runtime is the developer's work, and the recommended practices are concrete:

- Run as a non-root user and apply least privilege to that process user.
- Drop Linux capabilities that aren't needed.
- Use a read-only root filesystem.
- Mount only the directories that the tools require.